An event stream on a self-hosted Claude Managed Agents server delivers only the events that occur after it opens. In the Python SDK, enter the stream and send the message from inside it:

```python
with client.beta.sessions.events.stream(session_id) as stream:
    client.beta.sessions.events.send(
        session_id,
        events=[
            {
                "type": "user.message",
                "content": [{"type": "text", "text": "What did you just do?"}],
            },
        ],
    )
```

Here `client` is an `Anthropic()` instance. Confirm beforehand that the session is idle, using the server's console or `ant beta:sessions connect`. Otherwise, a loop that stops at the end of a turn can be stopped by an earlier turn before the new reply comes in.